A restaurant chain halts its supply-ordering agent, yet a vendor confirms an order that the session history lists as interrupted. On a self-hosted Claude Managed Agents server, MCP and custom tool calls that were already sent can complete regardless of what the history shows. The chain's own application can also launch a custom tool call while the agent's status is `paused`. The remedy is to shut down that application and consult the ordering tool's own records.

Other activity is harder to see. MCP tool listings can retry after the pause, and web searches and web fetches can run without leaving an entry in the history. For these, too, the records kept by the tool are the place to check what happened.